**Q: My S&P Global Corp Dev tear sheet runs past 2 pages. What gets trimmed, and in what order?**

The Corporate Development (Corp Dev) template of the S&P Global plugin's tear-sheet skill sets six steps, each completed before moving to the next:

1. Omit the Ownership Snapshot entirely.
2. Reduce the Customer Analysis prose under Revenue Mix to 2 sentences max.
3. In Valuation Context, keep the peer comp table and cut the interpretive paragraph below it.
4. In Precedent Transactions, keep the "not available" note, removing it if space-critical.
5. In Capital Structure, keep the table and cut the interpretive paragraph below it.
6. Compress each Strategic Fit Analysis bullet to 2-3 sentences max, without removing that analysis.